**Q: What values should my dashboard expect when grouping token usage by product?**

With `group_by[]=product` on the Claude API's beta endpoint `GET /v1/organizations/analytics/usage`, `group.product` names the product surface that produced the usage. Values include:

- `chat`, `claude_code`, `cowork`, `office_agent`, `claude_in_chrome` and `claude_design`
- `claude_tag`, which is Claude Tag, the Claude product in Slack
- `chat_cowork_unified` and `claude_meetings`
- `science`, which is Claude Science
- `cc_security_autopatch`, which is work that Claude Security runs for the organization

Plan for two fallback cases as well. The field can be null on grouped rows whose usage cannot be attributed to a known surface, and some unattributed usage is reported as "other".